A correct audience does not prove that the calling agent should have access. In self-hosted Claude Managed Agents, whoever authors an agent can ask the server for a signed identity token aimed at a given receiver's audience. The receiver, whether an MCP server or a gateway, therefore needs a rule for each agent that it allows, and subagents need rules for their own IDs. Those rules match the agent's ID in the API, which the token carries in the `agent_id` claim.